# Two chains, one report: Chain 3 compared with Chain 4

Anthropic's Claude for Manufacturing plugin links its skills into numbered chains, in which one skill hands its output to the next. The daily-production-report skill, which produces the morning production report, holds the second position in two of them.

| | Chain 3 | Chain 4 |
|---|---|---|
| Name | Morning plant pulse (scheduled) | Breakdown to next report |
| Position of daily-production-report | Step 2 | Step 2 |
| Skill that comes before it | `data-consolidate` | `breakdown-diagnosis` |
| Contract for what it receives | `../../shared/contracts/consolidated-dataset.md` | `../../shared/contracts/downtime-record.md` |

Chain 3 is distinguished by its timing. No other chain in the plugin is scheduled, and it runs overnight so that the report exists before the morning meeting. Every part of it is read-only, which is the reason it has no need of an approval gate.

Chain 4 starts from a breakdown. The diagnosis arrives as a downtime record, and Step 7 of the report skill folds that record into the downtime log and the exceptions with no transformation. The chain's step numbers and the skill's internal step numbers are separate counts: the skill is step 2 of the chain, and Step 7 is a stage inside the skill.

The metrics that the skill names for itself are OEE (overall equipment effectiveness) visibility, supervisor hours, and downtime and scrap cost visibility. The cost metric does not depend on Chain 4. Step 5 of the skill prices downtime and scrap on every run, including runs into which no breakdown diagnosis was fed.